**Old and new MCP keys side by side in DNS**

After a key rotation, a domain may carry both an older and a newer MCPv1 TXT record. The older one does not override the newer one: the official Model Context Protocol (MCP) Registry, currently in preview, attempts all valid published MCP keys. At least one record must hold the public half of the private key doing the login. For cleanup, remove only retired MCP authentication records that are no longer needed, and preserve active keys along with TXT records for other services. This is how DNS authentication through `mcp-publisher login dns` handles multiple records.